**GitHub prerequisites for a Claude Code project**

The GitHub prerequisites apply when a Claude Code project (public beta) will work on code, and there are three. The code is on github.com rather than GitHub Enterprise Server, GitLab, or Bitbucket. Your connected GitHub account has push access to the repository. The Claude GitHub App is installed on that repository. Check all three before you create the project.